**`path` in Update a Memory**

The `path` body parameter of the Claude API's beta Update a Memory endpoint sets a new path for a memory, which renames it. A memory is a text document at a path inside a memory store. The parameter is optional and typed as string or null; leaving it out keeps the current path. Renaming does not affect the memory's `id`.

```bash
curl https://api.anthropic.com/v1/memory_stores/$MEMORY_STORE_ID/memories/$MEMORY_ID \
    -H 'Content-Type: application/json' \
    -H 'anthropic-version: 2026-10-21' \
    -H 'anthropic-beta: agent-memory-2026-07-22' \
    -H "Authorization: Bearer $ANTHROPIC_API_KEY" \
    -d '{"path": "/projects/alpha/notes.md"}'
```